Keyword research, briefs, blog posts, structured data and llms.txt can all be produced from within Claude by one marketplace plugin, according to that plugin's listing. The listing says it will "write briefs and blog posts and publish them after you approve them", so publication waits for the user's approval. The plugin making these claims is Hermoso SEO & AI Search, which is meant to help a website get found in search engines and named in AI answers.